**Activate**, **Finish Setup** and **Open Claude Console** are three labels you can see on the button of the Claude page in the Google Cloud console, and each reflects the Anthropic organization for Claude Models on Google Cloud (Anthropic managed):

- **Activate** begins setting up the organization.
- **Finish Setup** means the organization exists but setup is incomplete. An administrator has to finish the organization details form.
- **Open Claude Console** means the organization is active.